**Parallel solvers in math-olympiad**

"Parallel solvers" is the math-olympiad skill's setting for how many solve attempts run side by side on a competition problem. Its default depends on the model tier: 12 on Haiku, 6 on Sonnet and 4 on Opus. The skill, part of the anthropics/claude-plugins-official repository, calls the Haiku value a "wide fan" and explains that each individual Haiku solve is weaker, so the skill casts a wider net. These numbers are listed in the skill's reference file `model_tier_defaults.md`.